The SECURITY.md file of the GitHub repository anthropics/claude-for-financial-advisors is the security policy for Claude for Financial Advisors, a plugin that gives financial advisors ready-to-run workflows for Claude Cowork. The policy names Anthropic as the repository's maintainer. Its first request goes to anyone who finds a security issue in the plugin: "please report it responsibly and do not open a public GitHub issue." The channel that it offers instead is Anthropic's security program on HackerOne.